**I turned on "Run directly on this PC" for Claude Science on Windows. What can Claude run now, and do pip installs always come from PyPI?**

In that mode, where code runs on Windows instead of in the default virtual machine, Claude can run Python with pip packages, programs in your Program Files folder, and R scripts using the R you've installed yourself.

The package source depends on your Claude desktop app version. With version 19.39161 or later, packages come from your organization's package mirror if it has one, and installs fail if that mirror needs a login. Earlier versions use public PyPI.

Conda packages and Claude Science's built-in R don't work yet in this mode, and your files are less protected than in the virtual machine.